**Q: Found a blog post describing an agent I'd like to reproduce on Claude Managed Agents. I assume that means a throwaway setup script full of API calls?**

Files are an option, and they can be committed. Fetch the page, write the definition as files under `agents/<agent-name>/`, then sync them with the `ant` CLI:

```
ant apply
```

In Claude Managed Agents (beta), agents, environments and skills can all be kept as version-controlled files this way. `ant apply` uses `claude-lock.json`, where it records the agent's ID. From then on, change the agent by editing its file and re-running; an update made outside the files makes the next `ant apply` refuse to run.

For one-off work, `ant` also drives the API from the shell, with `--transform` and `@file` inlining.